# Glossary: terms in the usage report of a compacted Claude request

These entries apply to threshold compaction, a beta feature of the Claude Messages API. It is enabled with the `compact-2026-01-12` beta header and a `compact_20260112` edit, and it summarizes older context once input tokens reach a trigger.

**Compaction step.** The extra round of sampling in which the summary is written. The API bills it, and it counts toward rate limits.

**Sampling iteration.** One round of sampling inside a request. A request that compacts runs a compaction iteration and then the main message iteration.

**`usage.iterations`.** An array with one entry per sampling iteration. Each entry has a `type`, for example `"compaction"` or `"message"`, along with `input_tokens` and `output_tokens`. Every response carries the array while the beta is enabled, whether or not anything was summarized.

**`compaction` entry.** An entry that shows up only when the request itself triggered a new compaction. Sending back a `compaction` block from an earlier turn produces no such entry and adds no compaction cost, and the top-level usage fields stay accurate for that request.

**Effective context size.** The size of the context after compaction, given by the token counts of the final entry in the array. If the last entry is a `message` iteration with 23,000 input tokens and 1,000 output tokens, those figures describe the shortened context, even when the `compaction` iteration before it read 180,000 input tokens.

**Trigger check.** The comparison of input tokens against the threshold. With server tools such as web search, it happens at the start of each sampling iteration, so a single request can compact more than once. The trigger threshold and the amount of output generated determine whether it does.